# How to continue a stopped response with the Anthropic PHP SDK

Version 1.25.0 of the Anthropic PHP SDK, released on 2026-12-22, added support for resumption, which means continuing a response that stopped at a limit. The steps below assume that version or a later one.

1. **Turn on the beta.** Send the `resumption-2026-10-08` beta and enable `resumption`. Both are part of the setup for continuing a response that stopped at a limit.
2. **Set the server's working time if you need to.** The same release added `server_timeout_minutes`, which sets how long the server works on a request.
3. **Consider the helpers for resuming.** The release added `BetaAutoResumeMiddleware`, a middleware that resumes stopped turns. It also gave threads the ability to resume a turn from its token.
4. **Fix any code that reads refusals.** In the beta types, `stop_details` became a union in 1.25.0, so it can hold more than one kind of value. Check its type before you read a refusal's fields. One of the additions to the beta `stop_details` types was `schema_enforcement_failed`.

The name `schema_enforcement_failed` arrived in two stages. Version 1.24.0 (2026-12-21) introduced it as a stop reason, together with the models `claude-opus-5-6` and `claude-sonnet-5-6` and with thinking titles in beta. One day later, 1.25.0 added it to the beta `stop_details` types. An application that branches on why a response ended should therefore account for the name in both places once it runs on 1.25.0.